**Worked example: one prompt, from lost deals to a React dashboard**

A sales lead wants Claude to explain recent losses to three competitors and turn the findings into battlecards, which are per-competitor references for sales calls. Her CRM is already connected (HubSpot and Salesforce are examples of CRMs to connect), so Claude can retrieve closed-lost deals automatically.

The first half of her prompt covers research:

```
Pull the closed-lost deals in our CRM from the last 6 months where DataGuard, BackupPro, or SecureVault appear in the competitor field. Read the deal notes for each competitor and tell me what patterns you see for each one. Search the web for their websites, G2 reviews, and recent positioning to find additional information.
```

This sets a time window, names the field to filter on and asks for patterns competitor by competitor. The last sentence depends on Web Search being on. In the new Claude experience no such toggle exists, and Claude searches when it helps.

The second half covers the deliverable:

```
Then, build a React-based competitive intelligence dashboard with a list view showing all three competitors and detailed battlecards for each. Build it like a modern analytics dashboard - clean, flat, metric-dense, with that tech meets creative minimalism. Think calculator app but for competitive intelligence.
```

Here she names the technology (React), the structure (a list of all competitors plus a detailed card for each) and the visual style. To adapt the prompt, swap in your own competitor names, period and style description.